**Staging uses the Claude API, production uses Amazon Bedrock. Must the fallback credit header be an environment variable?**

No, a constant works. `fallback-credit-2026-07-01` is valid on both, and on every other platform with fallback credit: Claude Platform on AWS, Microsoft Foundry, Amazon Bedrock (bedrock-runtime), and Claude Models on Google Cloud, whether Anthropic managed or Google managed.

Fallback credit is the Messages API beta that makes retrying a refused request on another Claude model cheaper. Send the header on the original request and again on the retry that carries the refusal's `fallback_credit_token`. Supported models still vary by platform, so check those for each environment. Claude Opus 5.6, for example, is listed for the Claude API and Amazon Bedrock (bedrock-runtime), but not for Amazon Bedrock.